**Q: I came across something called Revyl in the Claude marketplace. What is it for?**

Revyl is a plugin listed in the Claude marketplace on claude.com. It does two main jobs from inside Claude. The first is browsing Revyl Atlas, which the listing describes as your team's shared record of how your app behaves. The second is running live iOS and Android devices hosted in the cloud. In practice, that means you can ask Claude to look at the Atlas map of an app's screens and flows, or to start a cloud device, without leaving the conversation. You sign in with a Revyl account and choose an organization to use it.